Compliance API recording starts when an organization on Claude Platform on AWS accepts the terms for Enterprise Frontier Safeguards (EFS), which is in beta. From that point the API is on and records the organization's activity. In a Claude Console organization that has EFS, you can't turn the Compliance API off yourself, so treat the recording as part of the decision to accept.